A veterinary-clinic software vendor ran Claude over a few of its own bug tickets, and the scores looked nothing like the coding numbers Anthropic publishes for Claude Platform. Before comparing the two, the developer needs to know what those numbers measure.

Anthropic's internal agentic-coding benchmark is a set of 370 repository tasks, and the tests of each repository decide whether an attempt succeeded. The API figures came from a plain API agent with output capped at 128,000 tokens. Every dollar figure is a cost per attempt, not per solved task.

A like-for-like comparison therefore grades the vendor's tickets with its own repository tests, notes the output cap in use, and divides spend by attempts. For the actual choice between Claude models, Anthropic recommends comparing on cost per completed task rather than per token.